**Someone told me you can get a first Claude skill built and tested in under an hour. True, or is it really a multi-day job?**

That's true, going by Anthropic's own estimate. Its "Complete Guide to Building Skills for Claude" says to expect about 15-30 minutes to build and test your first working skill using the skill-creator. A skill here is a set of instructions, packaged as a simple folder, that teaches Claude a specific task or workflow. The guide also says that by the time you finish reading it, you'll be able to build a functional skill in a single sitting. Note that the 15-30 minute figure is tied to using the skill-creator.